**Q: What does TypeScript demand that Python doesn't when you port between them?**

Interfaces and contracts. That was the gap in Mike Krieger's Python-to-TypeScript migration, as Anthropic described it on July 16, 2026. Python doesn't require declaring what shape of object a function accepts or what it returns:

```python
def register(handler):
    handler.setup()
    return handler.run({"retries": 3})
```

Any object with `.setup()` and `.run()` works here, and learning which objects actually get passed in means reading the whole codebase. In the TypeScript version, the contract must be written down before the code compiles:

```typescript
interface RunResult { ok: boolean }

interface Handler
{ setup(): void;
run(opts: { retries: number }): Promise<RunResult>;
}

function register(handler: Handler): Promise<RunResult> {
handler.setup();
return handler.run({ retries: 3 }); }
```